**Finding a mounted repository's resource ID**

Updating a GitHub repository that is mounted on a Claude Managed Agents session, for example to rotate its token, calls for the ID of that session resource. Java code obtains it in two steps: list what the session holds, then convert the matching entry to its GitHub form and read the ID. With `listed` holding the list result and the repository in first position, the conversion is `listed.data().get(0).asGitHubRepository().id()`. The listing itself comes from the beta method `client.beta().sessions().resources().list(session.id())`.